In the Zoom plugin's granular OAuth scopes reference, `contact_center:update:queue:admin` covers three Zoom Contact Center endpoints: updating a queue, updating a queue's interrupt settings and assigning a queue menu based interrupt. Its counterpart `contact_center:delete:queue:admin` covers four: deleting a queue, batch deleting queues, deleting a queue's interrupt menu configuration and deleting an attendee from a scheduled callback event.